**Collecting citations while streaming in Ruby**

A program that displays citations during a streamed response may want one citation at a time or the growing list. The Anthropic Ruby SDK's streaming helpers offer both on one event of a `MessageStream`. Its `citation` accessor gives a `Citation` object, and its `snapshot` accessor gives every citation gathered up to that point as an `Array[Citation]`. This event type is called `CitationEvent`.

```ruby
current = event.citation
all_so_far = event.snapshot
puts("#{all_so_far.length} citations")
```